**`inferenceCredentialKind` set to `external-idp`**

Setting `inferenceCredentialKind` to `external-idp` turns on identity provider sign-in for Amazon Bedrock in Claude Desktop on 3P (2.7032.0 or later), where users sign in with an OpenID Connect provider and a proxy calls Bedrock. The in-app configuration window shows the same choice as **Credential kind**: **Identity provider sign-in (OIDC)**. An example `.mobileconfig` payload for Okta:

```xml
<key>inferenceProvider</key>
<string>bedrock</string>
<key>inferenceBedrockRegion</key>
<string>us-west-2</string>
<key>inferenceBedrockBaseUrl</key>
<string>https://bedrock-proxy.example.corp</string>
<key>inferenceCredentialKind</key>
<string>external-idp</string>
<key>inferenceIdpOidc</key>
<string>{"issuer":"https://YOUR_ORG.okta.com","clientId":"YOUR_CLIENT_ID","redirectPort":53180}</string>
<key>inferenceModels</key>
<string>["us.anthropic.claude-sonnet-5"]</string>
```